**Pulling surrounding turns for context**

A podcast-editing service got a Safety Case, the notice Anthropic sends when flagged messages need the team's investigation. The case named two messages, and a developer wanted the eight turns around them, whose IDs were in the app's logs.

On Claude Platform, the Safety Cases API (beta, part of the Compliance API) isn't a general message lookup. An access token with the `flagged_messages:read` scope can read a message only if one of the organization's Safety Cases lists it. The eight unlisted turns are out of its reach.

The developer takes IDs from the case's `transcripts` field and reads each one with the Python SDK:

```python
client = anthropic.Anthropic()

item = client.beta.compliance.review.items.retrieve("msg_01XFDUDYJgAACzvnptvVoYEL")

print(item.to_json())
```

The SDK gets the token from the CLI sign-in or federation settings, so `ANTHROPIC_API_KEY` and `ANTHROPIC_AUTH_TOKEN` must be unset.